**Making an `ant` CLI profile outrank a Claude Code subscription login**

Claude Pro, Max, Ultra, Team, and Enterprise users authenticate in Claude Code by default with subscription OAuth credentials from `/login`. Running `ant auth login` doesn't displace that login on its own, because the profile it writes ranks lower unless it is selected by name. Naming it lifts the profile into the tier above `/login`, shared with Workload Identity Federation credentials. The environment variable for this is `ANTHROPIC_PROFILE`:

```bash
export ANTHROPIC_PROFILE=default
```